**Briefing: ownership and reporting in the value-creation-plan skill**

This briefing covers how `value-creation-plan`, a private-equity skill in Anthropic's anthropics/financial-services repository, assigns responsibility for a post-acquisition plan.

*Who owns which metric.* The KPI dashboard template has columns for the current value, the Year 1 target, the owner and the reporting frequency, and it lists seven KPIs. Revenue belongs to the CEO. EBITDA, EBITDA margin and cash conversion belong to the CFO. The CRO holds new customer wins and net retention, and the CHRO holds employee turnover. Six of the seven are reported monthly, and new customer wins is reported weekly.

*When the rhythm starts.* The reporting cadence of weekly flash, monthly review and quarterly board is implemented in Days 31-60 of the 100-day plan, the phase called "Plan & Initiate". That same phase finalizes the strategic plan and communicates it to the organization, launches the top 3-5 value creation initiatives, begins add-on M&A pipeline development and hires for critical gaps.

*What the skill cautions.* Top-line EBITDA alone does not reveal what is working, so the skill says to follow P&L impact at the level of each initiative. It treats management buy-in as critical, which is why the plan is to be developed with management and not imposed on it. Assumptions should always be pressure-tested with operating partners or industry experts.

*Where it is written down.* The deliverable is a Word document or PowerPoint that includes the KPI dashboard and an accountability matrix of who owns what. Alongside them are a one-page executive summary, an EBITDA bridge chart (the walk from current to target EBITDA), one page of detail per lever and the 100-day plan timeline. An Excel model backs the bridge.